**BoardWise: an educational plugin for licensing-board matters**

BoardWise is a plugin listed on the Claude marketplace, where its listing introduces it with the line "Calm board-defense guidance for licensed pros." It is an MCP (Model Context Protocol) server, a service that supplies tools for Claude to use. The listing describes the server as read-only and educational, and its subject is the matters that licensed professionals face before state licensing boards.

The intended audience spans several occupations. Nurses, physicians, pharmacists and social workers are named, as are holders of a CDL (commercial driver's license). The list ends with "and others," so it is not limited to those five groups. What the users have in common is a license and a state licensing-board matter.

The listing names four things that Claude can do with BoardWise. It can look up response deadlines that are specific to a jurisdiction. It can generate a structured outline for a response letter. It can search the library of educational guides that BoardWise keeps. It can also surface curated resources.

Two statements in the listing apply across all of this work. The first concerns the nature of the output: every response is general educational information and is not legal advice. That limit covers a deadline lookup as much as a letter outline. The second concerns data. According to the BoardWise listing, no personal or case data is transmitted, stored, or sent to third parties.